# Editing exercise: rewriting the top of an eval page

A hand-written page in the `claude-api` skill's eval and hillclimb workflow starts by saying what it is. Two weak drafts are revised here, with illustrative values.

**Draft 1, a results page during round 3**

> Results: 0.71

Nothing tells a reader what ran or whether 0.71 is good. The revision:

> Flow `ticket-routing`, 40 cases x 3 reps, grader `<grader>`, model `<model>`, built `<build time>`.
> This page compares every variant tried so far on the same cases.
> The score measures the share of tickets routed correctly; higher is better.
> Round 3: 26/40 cases

The first line gives flow, cases x reps, grader, model and build time. One plain sentence follows on what the page shows. Because a score appears, the header states what it measures and which direction is better. The last line uses the `N/M cases` label for a round still in progress. Once the round finishes, the script overwrites this same file; it does not save a new page for each step.

**Draft 2, an inputs review page**

> Here are some sample inputs. Thoughts?

An inputs review shows every input, not a sample, each in full with its id and tags. It also prints the question and how to reply:

> Flow `ticket-routing`, 40 cases, built `<build time>`.
> This page lists every input in the eval set.
> Question: which cases should be changed or dropped? Answer in chat, by case id.

Grader and model are missing here because the header includes only the items that exist yet. On both pages, anything long starts collapsed.